Human grading means that a person reads each answer a model gives in an eval. It delivers the best quality of the three grading methods, but it is slow and costly, so it comes last, behind code-based grading and an LLM judge (a second model that checks answers). Claude Academy's Introduction to Evals course names the exceptions: people remain the right graders for specialized, high-stakes work and for answers that come down to judgment.